**What goes in `provider_config` for an AWS KMS key?**

*Anthropic Admin API, Python SDK. I have the ARN. What else?*

Two entries: a `type` of `"aws"` and the ARN under `kms_arn`. Customer-managed encryption keys (CMEK) are handled through `client.beta.organization.external_keys`, which is in SDK releases from August 26, 2026 on. The registration call also takes a display name and a `geo` value, both outside `provider_config`:

```python
key = client.beta.organization.external_keys.create(
    display_name="prod-key", geo="us",
    provider_config={"type": "aws", "kms_arn": "arn:aws:kms:..."},
)
```

Hold on to `key.id`, since later calls refer to the key by it. An AWS-hosted key does not mean you are on Claude Platform on AWS. If your organization does run on that platform, this form doesn't apply, because the client differs there.